The Claude Enterprise security center, the page that compares an organization's Claude settings with Anthropic's recommended configuration, opens in two steps. First, open the account menu in Claude and choose "Organization settings." Second, select "Security posture." The item to select carries the label "Security posture," even though the page it leads to is known as the security center.